The response of List Slack Channels (`GET /v1/organizations/claude_tag/slack_channels`), a beta Claude Tag endpoint of the Claude API, has two top-level fields. `data` is an array of `BetaClaudeTagSlackChannel` objects, the channels on the current page, with the newest first. `next_page` is either a string or null: it holds the cursor for the following page and is null on the last page.